**Q: I came across something called Ankra in the Claude marketplace. What is it for, and what does it connect Claude to?**

A: Ankra is a plugin listed in the Claude marketplace for building, shipping and operating Kubernetes with Ankra. Its link to the Ankra platform is a connector, also named Ankra, which connects to `platform.ankra.app`. That connector is how the plugin connects the hosted Ankra MCP server. Alongside the connector, the plugin adds agent skills and slash commands for Kubernetes work, such as standing up a cluster, shipping a service and triaging a failure.